**Remove Slack Channel leaves Slack untouched**

Remove Slack Channel, the beta Claude API endpoint at `DELETE /v1/organizations/claude_tag/slack_channels/{id}`, acts only on what Claude Tag holds for a channel, such as its stored settings, sessions, memory and routines. It does not delete or alter the channel in Slack, and the messages in that channel stay as they were. The Claude Tag data that it does delete cannot be restored.